### The user clicked "Reject". Now what?

*Hi all! I built a little approval dialog for my Claude Managed Agents app in Python. When someone says no to a custom tool call marked `"ask"`, what exactly goes back? An empty result, maybe?*

No result at all. Send a single confirmation carrying the refusal, leave the tool unexecuted, and skip `user.custom_tool_result`:

```python
client.beta.sessions.events.send(
    session.id,
    events=[{
        "type": "user.tool_confirmation",
        "tool_use_id": event.id,
        "result": "deny",
    }],
)
```

Here `event` is the `agent.custom_tool_use` event whose `evaluated_permission` is `"ask"`, meaning the call is waiting for a decision. In your handler, put both the tool execution and the result event behind an `if approved:` check, so the Reject button reaches only the confirmation. The Approve button is the path that sends `"result": "allow"`, runs the tool and then posts its output.